A bus depot mechanic has noticed that one charger in the yard leaves vehicles uncharged by morning, with several recent sessions ending in failure or delivering nothing. He wants an explanation drawn from those sessions. The depot runs its chargers on Monta and has the Monta plugin for Claude installed. The command for this is:

```
/diagnose
```

It asks Monta AI why a charge point is failing, working from that charge point's recent failed charges and its recent zero-energy charges, meaning sessions in which no energy was delivered. Those are the sessions he has been seeing. If he also wants the unit's status, connectors, statistics and logs, the same plugin's `/charge-point` command gives a deep dive on one Monta charge point.